A fire drill empties the office just as a grant-writing tool's admin starts connecting an AWS account to Anthropic. On the second try, the account turns out to be attached to a different organization.

Linking an AWS account in the Verification Portal is part of setting up zero data retention (ZDR) for end customers on Amazon Bedrock, and each failure has its own remedy:

- **The 10 minutes ran out:** Request access in AWS again.
- **The account is linked to another organization that holds your user profiles:** Request access in AWS again and sign in to that organization.
- **The account is linked to another organization that doesn't hold your user profiles:** Contact the Anthropic account team. You can't unlink an AWS account yourself.
- **The portal doesn't show the terms:** Contact the Anthropic account team.

The admin's first check is where the user profiles live.